**Questions about approvals that come from more than one client (Claude Managed Agents, Python)**

These answers describe Anthropic's reference custom tool loop for Claude Managed Agents. The loop uses the Python SDK's `beta.sessions` namespace and needs Python 3.11 or later and `anthropic` 2.19.0 or later.

*What does an approval look like?*
It is one event, sent with `sessions.events.send(session.id, events=[event])`. Its `tool_use_id` is the ID of the tool-use event that is waiting, and `result` is `"allow"` or `"deny"`:

```python
{"type": "user.tool_confirmation", "tool_use_id": call.id, "result": "deny"}
```

*A teammate approves from another client while my prompt is open. Who wins?*
The first confirmation that the server has processed wins, whoever sent it. The loop stores it with `states.setdefault(event.tool_use_id, event.result)`, so a later confirmation cannot overwrite it.

*Does a confirmation count as soon as it appears on the stream?*
It counts only once it has a `processed_at` value. Before that it is merely queued, the server can still drop it, and the loop ignores it.

*What happens to my open prompt?*
It is cancelled. After every streamed event, the loop recomputes its tasks, keyed by (step, call ID). The prompt step no longer applies, so its task ends and any newly needed task starts.

*Does an allow always make my process run something?*
Only an `agent.custom_tool_use` call is run by the client. The loop reads the recorded state, or the call's `evaluated_permission` when none is recorded. `ask` opens a prompt for any tool type, while `deny` and closed calls need nothing. A custom call with any other permission value raises `RuntimeError` and is not run.

*Is there a risk?*
A script with access to an API key, a Claude API access token or a self-hosted worker's cloud credentials can approve its own call. Keep those out of its reach. If that is impossible, record your user's answer before sending it, and run an `ask` call only if that record allows it.